**When exactly is the limit checked?**

An online furniture shop has an agent write thousands of product descriptions. The finance lead asks the developer how often the spending cap is evaluated, and why one job finished slightly above it.

Claude Managed Agents enforces a session budget at one point: before every model request. The platform checks whether the session's consumed list cost, the spend it tracks for that session, has reached the cap. If it has, the thread about to make the request is paused, and the session goes idle with `stop_reason: budget_reached` rather than terminating. Because the check comes ahead of each request, the last request allowed through can itself cross the cap, which accounts for the overshoot. This gate is also why setting a budget is the way to enforce a limit, rather than polling usage and interrupting the session from application code.